Someone left a configuration file at a vineyard cooperative with four unlabeled strings in it, all related to Claude's tools in Slack. The developer who inherited it must work out which string is which.

In the Claude Tag API, the prefix tells what an ID refers to:

| Prefix | Refers to |
|---|---|
| `capp_` | a Bundle, a named set of access for Claude |
| `btgt_` | a Bundle target, one attachment of a Bundle |
| `slch_` | a Slack channel |
| `slws_` | a Slack workspace |

So `capp_011CZkZjLP1cWxj5EtMmdgbq` is a Bundle and `slch_011CZkZmRt4vNq8sHbYw2KdX` is a channel. One trap remains when adding a new channel to the file: a channel's `slch_` ID is not Slack's own ID for that channel, so a value copied out of Slack is the wrong one to send. The Claude Tag API is in beta and available to Claude Enterprise organizations only.